The thread helper, part of the SDK, handles four jobs for message threads, the Claude Messages API beta that sends only new messages on later turns. It builds each request, adds the beta header, keeps the full conversation, and replays that conversation when the thread can't be continued. In Python it is created with `client.beta.messages.thread(...)`. Its copy of the conversation exists in memory only while the helper object exists and is saved nowhere else, so keep your own copy when a conversation has to outlive the process.